A freelance designer is mocking up the strip across the top of a project tracker and asks whether she must design an alerts panel too. Her brief is the Canopy build plan, `prompts/canopy/BUILD_PLAN.md`, from Anthropic's archived GitHub repository anthropics/riv2025-long-horizon-coding-agent-demo, which specifies a JIRA-like app.

The plan lists the notifications bell only as a placeholder for a future feature. The top navigation itself is a 56px fixed header, sticky on scroll, in forest green (#1B4332) with white text. On the left sit the "Canopy" logo with a leaf icon, linking home, and a global search that Cmd+K focuses. The center holds the project selector dropdown and a "+ Create" button that opens the issue create modal. The right side has a filter/saved searches icon, the bell and a user avatar dropdown with profile, settings, theme toggle and logout.